A cloud session that has auto-fix on and is watching a GitHub pull request can be the reason a `@claude steward` comment doesn't start anything. Any other Claude session in the same Claude organization that already watches the pull request has this effect. Switch auto-fix off in that session, then repeat the comment, since Claude Code's PR Steward skips pull requests that such a session is watching.